**MCP tunnel: full compromise response or just the leaked-token steps?**

*No keys leaked that I know of. When else does a Claude Enterprise MCP tunnel count as compromised?*

Three further situations call for shutting the tunnel down and replacing it:

1. You suspect an intruder in a cluster or host that runs the tunnel stack, or in an Owner's account or session.
2. You checked the certificate authority (CA) fingerprint of each install, and nobody can account for a CA or token on the tunnel.
3. You tried to revoke a leaked token and failed twice.

These sit alongside the exposure cases: both a connect token and a setup token, or a CA or server certificate private key or its storage. When none of the cases applies, use the leaked-token response instead.